**Q: I copied my `credentials().create(vault.id(), ...)` line and renamed it to `update`, assuming the arguments line up. Is that right for the Claude Managed Agents Java SDK?**

No, the first argument changes. `create` takes the vault ID first, while `update` takes the credential ID first and receives the vault ID inside the builder through `.vaultId(...)`. You use `update` to rotate a credential stored in a vault (the holder of MCP server credentials), for instance after a token refresh:

```java
client.beta().vaults().credentials().update(credential.id(),
    CredentialUpdateParams.builder()
        .vaultId(vault.id())
        .auth(newAuth) // a built BetaManagedAgentsMcpOAuthUpdateParams
        .build());
```

The params class changes too, from `CredentialCreateParams` to `CredentialUpdateParams`. `newAuth` stands for the replacement token details. Both calls are in the SDK's beta namespace.